**`Ctrl+Fn+→` in Claude Code on macOS**

`Ctrl+Fn+→` is the MacBook equivalent of `Ctrl+End`, the shortcut that jumps to the latest message in Claude Code's fullscreen rendering, a research preview. On macOS the chord doesn't reach Claude Code, which leaves a MacBook keyboard with no working jump-to-bottom chord by default. Three alternatives exist:

1. Click the `Jump to bottom` button.
2. Scroll to the bottom with the mouse wheel, which resumes following new output.
3. Rebind the `scroll:bottom` action to a chord that your keyboard can send.